"The right answer in Texas is the wrong answer in California" is the reasoning Anthropic's `employment-legal` plugin gives for starting with geography. Because rules change from one jurisdiction to the next, the plugin needs a list of each state and country where the company has employees, plus an escalation table recording which rules govern which location. Both come from the plugin's `cold-start-interview` skill in the claude-for-legal repository, which calls employment law "jurisdictional down to the bone."